# Timeline: From Claude Code to the First Claude Cowork Usage Snapshot

This sequence follows Anthropic's own account in its article "How people are using Claude Cowork."

**2025: Claude Code is released.** Anthropic said it was surprised by how many non-technical users started experimenting with the tool. People who had never opened the terminal before used it to create agents that organized folders, deduplicated files and wrote spreadsheet formulas.

**The design response.** Not everyone was comfortable there. For some people the terminal stayed a slightly intimidating place, which Anthropic called a literal "black box." Anthropic built Claude Cowork to bring the agentic capabilities of Claude Code into the chat interface that people were already using to talk to Claude.

**January: Claude Cowork launches.** Since then, according to Anthropic, Cowork has become an especially potent tool for "knowledge work," meaning work focused on the creation and exchange of information. The tasks people bring to it are often connective ones that are not the hallmark of a specific role: drafting a status update, building a slide deck, or condensing reams of research into a single report.

**May 11–31, 2026: the sample is gathered.** Anthropic drew 1.2 million anonymized and aggregated Cowork sessions from more than 600,000 organizations. An automated system sorted them into a taxonomy of 20 categories of work.

**What was planned next.** Anthropic called the result a single snapshot of a product that was still new and whose uses were evolving quickly. It meant the article as a reference point for people working out how to integrate AI products into daily work, and said it planned to continue publishing data as usage grows and shifts, reporting on what changes over time.